For someone who wants Jus Mundi's speed-focused Light AI mode inside Claude, the entry to look for in the Claude marketplace on claude.com is the one described as "AI-powered global arbitration intelligence". Its page offers an "Add to Claude" option, and its full name is Jus AI by Jus Mundi (Light Mode).